In the financial model for a dating app's profile-feedback feature, the price per token drops automatically as usage climbs. The developer assumed that a higher usage tier on the Claude API brings a cheaper rate.

That assumption should come out of the model. The standard usage tiers (Start, Build and Scale) all pay the listed model prices. Moving up a tier raises rate limits. On Claude Sonnet 5.6, for example, the listed $2 per million input tokens and $10 per million output tokens hold on any standard tier.

Volume discounts might be available for high-volume users, and they are negotiated case by case, so none is guaranteed. Enterprise customers can email sales@anthropic.com about custom pricing. Academic and research discounts might also be available. Until a discount has been agreed, the forecast should use list prices.